**Q: We run on Claude Platform on AWS. I tried copying the api.anthropic.com curl for updating a memory store. What should the AWS version look like?**

The host and the authentication both differ. The beta Update a Memory Store call on Claude Platform on AWS goes to a regional `aws-external-anthropic` host, is signed with AWS SigV4 using your AWS credentials and session token, and sends your workspace ID in `anthropic-workspace-id`:

```bash
curl https://aws-external-anthropic.$AWS_REGION.api.aws/v1/memory_stores/$MEMORY_STORE_ID \
    -H 'Content-Type: application/json' \
    -H 'anthropic-version: 2026-10-21' \
    -H 'anthropic-beta: agent-memory-2026-07-22' \
    --aws-sigv4 "aws:amz:$AWS_REGION:aws-external-anthropic" \
    --user "$AWS_ACCESS_KEY_ID:$AWS_SECRET_ACCESS_KEY" \
    -H "x-amz-security-token: $AWS_SESSION_TOKEN" \
    -H "anthropic-workspace-id: $ANTHROPIC_AWS_WORKSPACE_ID" \
    -d '{}'
```

It is a POST request. Put the `name`, `description` or `metadata` changes in the JSON body in place of `{}`.